The error "Named export 'SeverityNumber' not found" can appear while setting up OpenTelemetry export for the Anthropic TypeScript SDK. One remedy swaps `@opentelemetry/sdk-trace-node` for `@opentelemetry/api`, `@opentelemetry/sdk-trace`, `@opentelemetry/context-async-hooks`, and `@opentelemetry/core`, which permits the newest exporter. The other keeps that package and pins the exporter lower:

```bash
npm install @opentelemetry/exporter-trace-otlp-http@"<0.300"
```

The conflict arises because `@opentelemetry/sdk-trace-node` doesn't allow the newer `@opentelemetry/api` required by version 0.300.0 and later of `@opentelemetry/exporter-trace-otlp-http`.